The DSMB charter, as described in the example text for Section 10.1.6 of the FDA/NIH clinical protocol template in Anthropic's clinical-trial-protocol skill, is the approved set of rules under which the Data and Safety Monitoring Board operates. It is written and reviewed at the board's organizational meeting, and at that time each data element the DSMB needs to assess is clearly defined. The board provides its input to the study sponsor, National Institutes of Health staff or another party that the writer specifies.